LG CNS's file-mediated approach with Claude Code, in which each stage's output is saved as files for the next, began as a workaround. Before the 1M-token context window and memory features arrived, the team's hardest engineering problem was preventing quality degradation as context accumulated. Its solutions, persistent file-based memory and multi-agent coordination through file handoffs, anticipated capabilities Anthropic later shipped natively. LG CNS still treats decomposition and context chaining as core strategy, because at enterprise scale maintaining context taxonomy and output consistency matters more than raw context length.